**I assumed `quora-ads-campaign-plan` builds the campaign in my Quora Ads account once the plan is done. Is that how it works?**

No. The `quora-ads-campaign-plan` skill only plans, and Automations.app's listing says it works "without creating anything." It is one of the skills in the Quora Ads Optimizer - Automations.app plugin in the Claude marketplace. The plan it helps you produce covers four parts of a Quora Ads campaign: the objectives, the ad-set structure, the budgets and the measurement. Running the skill does not set up the campaign or its ad sets.